Clear verification points are the third condition that Anthropic's article "Building multi-agent systems: When and how to use them" asks teams to confirm before adopting multiple agents. A verification point is a place in the workflow where a subagent, an agent spawned by a lead agent for a specific subtask, can validate work without requiring full context. The article's example is blackbox verification: a verifier that only runs tests and reports results does not need the implementation context.